Sending an `image` block in a Claude Messages API request calls for a `model` value that supports image input. These IDs qualify, ordered from the smallest family list to the largest:

- Haiku: `claude-haiku-5-5`, `claude-haiku-4-5-20251001`
- Fable: `claude-fable-5`, `claude-fable-5-1`, `claude-fable-5-2`
- Mythos: `claude-mythos-preview`, `claude-mythos-5`, `claude-mythos-5-1`, `claude-mythos-5-2`
- Sonnet: `claude-sonnet-4-6`, `claude-sonnet-5`, `claude-sonnet-5-5`, `claude-sonnet-5-6`
- Opus: `claude-opus-4-5-20251101`, `claude-opus-4-6`, `claude-opus-4-7`, `claude-opus-4-8`, `claude-opus-5`, `claude-opus-5-5`, `claude-opus-5-6`

Together they make up the supported models for Claude's vision feature.